Raising a retry limit takes three actions: locating the file, changing the value, and running the tests. One JavaScript snippet can cover all of them, with its final line handing the edited file's path and the test output back to Claude:

```javascript
const files = await $`rg -l "function retryPolicy" src`.text();
const target = files.trim().split("\n")[0];
await edit(target, "maxAttempts: 3", "maxAttempts: 5");
({ edited: target, tests: $`npm test -- retryPolicy`.nothrow() });
```

This is the kind of code that a supported model, Sonnet 5.5 for example, might produce in Code Mode, the experimental Claude Code feature where Claude Code runs JavaScript that Claude writes to call tools.